Teachers using a curriculum-planning agent say its status messages are too technical. While Claude Sonnet 5 works through a long job, it reports on files and tool calls, and the teachers only want to know which lesson is finished. The developer thought about rewriting each message in code.

Claude Sonnet 5 already posts regular user-facing updates during long agentic runs, and the prompt can shape them. If their size or subject matter misses the audience, the prompt should state explicitly what an update ought to look like and supply examples:

```text
Write progress updates for teachers: one plain sentence naming the lesson just completed and the next one. Do not mention file names.
Example: "The fractions lesson is drafted, and decimals comes next."
```

Both parts belong in the prompt. The description sets the length and contents, and the sample shows the finished form.